**I'm an admin on Claude Enterprise. Where do I see which services the connector restriction applies to right now, and what if a tool we use is missing?**

Open Organization settings > Organization and access to view the current list of connectors covered by "Restrict verified-domain connectors to your enterprise." That setting stops Claude accounts outside your Enterprise from connecting the listed services, such as Notion, Linear or Microsoft 365, with an email address on your verified domains.

If a connector you use isn't listed, contact Anthropic's support team to request it. Enforcement also relies on the service sharing the account's identity during connection. Without that identity, Claude can't run the check and the connection proceeds normally.